**I send `group_type`, but it doesn't come back. Inconsistent?**

*Listing organization rate limits through Anthropic's Admin API in Python with `client.beta.organization.rate_limits.list(group_type=...)`. The results have no `group_type` on them, which surprised me.*

That is the expected shape on API version `2026-10-21`, which newer SDK and `ant` CLI releases send by default. The request side is unchanged: `group_type` remains the query parameter. The response side moved, and the value is now nested as `group.type`.

You will find the same nesting in organization rate limit lists, in workspace rate limit lists, and in the response to setting a workspace's limits. The old top-level field is dropped silently, so keep your filter as it is and update only the code that reads the results.